`DELETE /v1/organizations/plugins/{plugin_id}/installation_settings/{target}` is the Claude Enterprise Plugins API endpoint that removes one target's installation setting from an organization-owned plugin. An installation setting controls who can use a plugin, and `{target}` is either the literal `organization` or a group's `rbac_group_` ID. The request needs an Enterprise Admin API key with the `write:plugins` scope. The plugin's `updated_at` timestamp stays as it was after the removal, and the change is recorded on the Compliance API Activity Feed.